**"New artifact" is grayed out in Claude**

A grayed-out "New artifact" option on the web or in Claude Desktop, showing "Contact your admin to request access to this feature.", is what an Enterprise user may see without the Artifacts capability. Creating, editing, publishing, and sharing are unavailable to that user. Opening shared artifacts, commenting, and changing their data remain possible as far as the assigned sharing level allows, with Contributor (use, save entries, and comment) as the ceiling even when the share was made at Editor level.